**Duplicate matching for MCP servers in Claude Code**

Duplicate matching is how Claude Code decides that two Model Context Protocol (MCP) server definitions describe one server, so that it connects only once. Across the local, project and user scopes, the match is by name. Plugin-provided servers and claude.ai connectors are matched by endpoint: one that points at the same URL or command as an enabled server of higher precedence counts as a duplicate.